# Design note: who controls model upgrades on Google Cloud's Agent Platform

**Context.** An organization deploys Claude Code to many users through Google Cloud's Agent Platform, formerly Vertex AI. Multi-user deployments should pin model versions, meaning they set `ANTHROPIC_DEFAULT_*_MODEL` variables to specific model IDs. Otherwise the `opus` and `sonnet` aliases follow Claude Code's built-in Agent Platform default, which may be behind the latest release or not yet enabled in the project. Startup fallback to an earlier or lower-tier model covers an unavailable default, while pinning gives the administrator control of upgrade timing.

**The update prompt.** Each time it starts, Claude Code checks that the project can use the models it plans to run. If a pin names an older version and the project can invoke the newer one, Claude Code offers to update the pin. A user who accepts gets the new model ID written to the user settings file, and Claude Code restarts.

**Pins that never trigger the prompt.**

| Pin | Claude Code version |
| :- | :- |
| In the `env` block of managed settings | No version condition |
| In the `env` block of project settings, local settings or settings passed with `--settings` | v2.1.354 or later |
| With a `VERTEX_REGION_CLAUDE_*` variable (a per-model region override) naming a region other than `global`, the default region or the newer version's region | v2.1.354 or later |

**Decision.** Place the pins in the `env` block of managed settings, so that users are not offered the update:

```json
{
  "env": {
    "ANTHROPIC_DEFAULT_OPUS_MODEL": "claude-opus-4-8"
  }
}
```